A developer packages an invoice-parsing service as a container. Each time it moves from staging to production, she edits the authentication settings in the source code and rebuilds. She wants the settings to live outside the code.

On Claude Platform, a profile solves this. A profile is a named configuration file that both the Anthropic SDK and the `ant` CLI read. It can hold the parameters for Workload Identity Federation, the mechanism that exchanges a JWT from her identity provider for a short-lived Anthropic token. She can ship a profile inside the container image, or keep one per environment and switch between them with no code change.

She writes `<config_dir>/configs/staging.json` and `<config_dir>/configs/production.json`, where `<config_dir>` is the SDK's configuration directory, then picks one by name at deploy time:

```bash
export ANTHROPIC_PROFILE=production
```